**Q: My create-session call for Claude Managed Agents succeeded, so the workspace's human review setting can't be blocking anything, can it?**

It still can. When Anthropic Human Review (Anthropic's review of automated safety monitoring findings) is off and the workspace can't run sessions, the failure shows up in one of two ways.

Usually, creating a session or sending it a message returns a 400 error with the code `workspace_human_review_disabled`. In some workspaces, though, the request succeeds and the session fails when it runs.

With the review off, sessions need direct use of Claude Platform, Enterprise Frontier Safeguards used for your own organization, and no attached user profile. If any is missing, use a workspace with Anthropic Human Review on.